To review uncommitted work in the middle of a Claude Code session, including both Claude's edits and your own, you don't have to exit. A view that sits next to the conversation and keeps updating as you work, called the diff panel, appears under fullscreen rendering. Under the classic renderer you get the diff dialog, which is displayed above the prompt and is meant to be closed after reading. Either one is opened by typing the same command:

```
/diff
```